**A big workflow fanned out into dozens of threads in my Managed Agents session. Who tidies those up, me or the platform?**

The platform does. A workflow run in Claude Managed Agents (beta) is the execution of a program that the agent wrote, and its agents work in session threads that the server creates as needed. The server also archives those threads, so your client has no cleanup step to write.

Trying to help tends to produce errors. While the run is open, whether running or idle, a request to archive one of its threads returns 400 with `error.details.error_code: "workflow_run_open"`. The one exception is a thread that the server has already archived. If you have code that archives threads as they finish, have it leave a run's threads alone.